`.env` holds the two image settings that change when a Docker Compose install of a Claude Enterprise MCP tunnel is prepared for a new release. For each of `PROXY_IMAGE` and `TUNNEL_CLIENT_IMAGE`, there are two cases. An image that was rebuilt and pinned for the new release in the previous upgrade step stays as it is. Any other image gets the new digest. Only verified or self-built digests belong here, because the daily renewal also runs the image in `PROXY_IMAGE`.